A mistyped path, an incorrect ID and a completely missing managed-agents beta header look alike from the client's side when it opens an event stream in Claude Managed Agents (beta). All three produce the same symptom, so the status code alone does not say which one is at fault. Debugging means comparing the path with the real endpoint, verifying `session_id` (and `thread_id` on a thread stream), and making sure `managed-agents-2026-04-01` was sent. The symptom they share is a 404 on the stream URL.